**`session.status_idled` or `session.status_idle`: is one a typo?**

I've seen both spellings for Claude Managed Agents. Which is real? Also, does it fire only when the agent needs approval?

**Answer:** Both names are real, and they refer to different things in Claude Managed Agents (beta).

- `session.status_idled`, ending in "d", is the webhook you subscribe to.
- `session.status_idle` is the event type that you find when you list a session's events.

The webhook is not limited to approvals. It fires every time a session goes idle, whatever the cause, and waiting for approval is only one example. Receiving `session.status_idled` therefore doesn't prove that the session needs something from you. To learn the cause, fetch the latest `session.status_idle` event and read its `stop_reason.type`.